# Implementation note: overriding `execute` in a TypeScript desktop driver for Claude

A driver for the computer use tool in the Claude TypeScript SDK extends the beta class `BetaAbstractComputerToolset20260801`, normally with one method per tool. A driver may also override `execute`. Before doing that, account for the following.

## Types

The override's `name` is typed `BetaComputerMemberName`, and its `input` is typed `BetaComputerMemberInput`. Import them from the resources path, which differs from the helpers path that holds the class:

```typescript
import { BetaAbstractComputerToolset20260801 } from "@anthropic-ai/sdk/helpers/beta/toolsets";
import type {
  BetaComputerMemberInput,
  BetaComputerMemberName
} from "@anthropic-ai/sdk/resources/beta";
```

## Construction

An `execute` override counts as an implementation of `type`, `key`, and `hold_key`, even when the class defines none of them. These three keyboard tools are gated: the constructor raises a configuration error unless it receives a `confirm` callable, which approves or refuses each call, or `configs` turns the tools off. A driver that constructed cleanly with only mouse and screenshot methods can therefore start failing once the override is added.

## Failures

Whatever error text a computer tool produces reaches Claude with local paths intact, and so does any text a tool returns. Both are cut at 4,096 characters. Catch exceptions and throw `ToolError` with wording you chose (Python drivers raise it).

One failure also affects the rest of the turn. The tool runner, which drives the agentic loop, answers each later computer call in that turn with this text:

```text
Not executed: an earlier computer action in this turn failed.
```

Browser calls receive a different message. If you replace the runner with your own loop, send that exact sentence for the skipped computer calls.